**My colleague says I have to convert my statements to JSON before the analyzing-financial-statements skill will read them. True?**

Your colleague is mistaken. JSON with structured financial statements is one accepted format, but the analyzing-financial-statements skill in Anthropic's claude-cookbooks repository lists four. You can also supply a CSV with financial line items, Excel files with financial statements, or simply a text description of the key financial figures. If your statements are already in an Excel file, that counts as a supported input as it stands. Whichever format you pick, the skill requires the financial data to be accurate.